**`CLAUDE_CODE_DISABLE_FEATURE_FLAGS`**

`CLAUDE_CODE_DISABLE_FEATURE_FLAGS` turns off feature-flag fetching in Claude Code when set to `1`, and it requires v2.1.319 or later. As a consequence, Remote Control and the other features that need feature-flag fetching are unavailable. This environment variable does not stop telemetry: event logging stays on unless `DISABLE_TELEMETRY` is also set.

```bash
export CLAUDE_CODE_DISABLE_FEATURE_FLAGS="1"
claude
```